Tagging timeline events by significance depends on knowing the matter's pivot fact, and finding the documents depends on knowing which folder holds them. The pivot fact is recorded, alongside the case theory, key facts and key dates, in a per-matter file at `~/.claude/plugins/config/claude-for-legal/litigation-legal/matters/[slug]/matter.md`. The folder location is derived from a default matter folder pattern in CLAUDE.md, the plugin configuration. Both are read when Anthropic's claude-for-legal `/chronology` skill (litigation-legal plugin) runs in `--matter` mode, on top of the context that it loads in every mode.